A nightly report or an hourly cleanup is the kind of timed task Claude can run as a scheduled job. For work such as bots and background workers, Claude can create a server, execute commands there and keep those processes running. Both abilities are listed for Ample Computer, the website and app hosting plugin in the Claude marketplace.